The same webhook can arrive more than once at an app running a multi-step Zoom Chatbot API workflow, the kind in which button clicks update stored state and bring up the next card. To keep a repeated delivery from being handled as a new event, the app should drop duplicates by checking the event ID, if one is available. This warning comes from the team-chat skill in the partner-built Zoom plugin, which is published in Anthropic's knowledge-work-plugins GitHub repository.